Generic advice is what worries Wen, a founder who still handles sales himself. He wants suggestions about prospects to reflect what his company sells and the kind of customer it fits best.

The Common Room plugin for Claude, a partner-built plugin in the anthropics/knowledge-work-plugins repository, handles this through company context. When company context is available, its skills tailor their recommendations to the user's product and ICP (ideal customer profile). The `compose-outreach` skill follows the same pattern: its email, call script and LinkedIn message are tailored to the user's company positioning when that is available.

Wen should note the condition. The tailoring depends on company context being available to the skills. The file that gives the details is `references/my-company-context.md`, so that is the one for him to read.